A brand manager at a retailer uses her holiday campaign layouts once a year. She moved them from claude.ai/design to Claude and assumed they would wait there untouched until next winter. Then she heard that her company has a retention period that covers artifacts.

That setting applies to her work, because a moved Claude Design project is an artifact. Where a retention period covers artifacts, a project or design system that moves to Claude, or has already moved, can be permanently deleted if nobody opens it for that period. The period starts on the day of the move. It restarts whenever someone opens or edits the artifact. To keep the seasonal layouts, she needs to learn the period's length and open them in Claude before it runs out.